Developers of a library-catalog system are asked to tag their pull requests by hand whenever Claude Code helped. Half of them forget, and the director of engineering no longer trusts the count.

The Claude Code Analytics API replaces the tagging. For developer productivity analysis, it tracks sessions, lines of code added and removed, and the commits and pull requests created using Claude Code. In each daily record, these appear as:

- `num_sessions`: distinct Claude Code sessions initiated by the actor (a user or API key)
- `lines_of_code.added` and `lines_of_code.removed`: totals across all files
- `commits_by_claude_code`: git commits created through Claude Code's commit functionality
- `pull_requests_by_claude_code`: pull requests created through Claude Code's PR functionality

The director's script calls `/v1/organizations/usage_report/claude_code` on the Claude API with Admin API credentials, one date per request, and adds up each actor's records for daily totals.